The claude.ai organization settings page, at https://claude.ai/admin-settings, is where a Claude Enterprise organization manages its custom roles. It is also where those roles get attached to groups. No other route exists for these changes: the Claude Admin API lets a script read custom roles under `/v1/organizations/rbac_roles` and see which roles each group carries, but it offers no operation that modifies a role or its group attachments.